An education company's deploy pipeline adds a rule letting Claude reach the course catalog host. The first deploy passes. A later one turns red with status `409`, and someone proposes deleting the old rule and creating it again on every run.

No deletion is needed. The pipeline calls the Claude Tag API (beta, Claude Enterprise organizations only, `anthropic-beta: experimental-claude-tag-2026-10-21`) to add a domain entry, an allow or block rule in a Bundle. The code `domain_already_exists` on an add request means that the Bundle already has an entry with the same `match` and `action`. That entry has the same effect as the one being added, so the pipeline should use it.

In practice, the step checks that `error.details.error_code` is `domain_already_exists`, takes the ID from `error.details.domain_id`, records it as the rule's ID, and continues. This handling is for add requests, since a refused update calls for different follow-up.